Jun is adding a helper to anthropic-sdk-typescript. It has two options that can't be used together and a numeric setting that has to stay within bounds, and his draft throws a bare `Error` in both cases. A reviewer asks him to change it.

The repository's CLAUDE.md says that when a check fails, code should throw the standard `TypeError`, or `RangeError` for a value out of range, wherever any JavaScript library would. It points to `buildHeaders`, which does this for a header name that isn't a string. The rule also covers options that can't be combined.

Jun therefore throws `TypeError` for the conflicting options and `RangeError` for the out-of-bounds number. CLAUDE.md advises against a bare `Error` because a caller can't tell it apart from anything else.